**Q: In the Foundry credentials card of Claude Desktop on 3P there's a "Credential kind" setting. I can't tell which value goes with which way of authenticating to Microsoft Foundry.**

Each of the three authentication approaches has its own value. Pick **Static API key** if you are distributing the Foundry resource's shared API key. Pick **Interactive sign-in** if users will sign in with their Entra ID account inside the app, whichever flow you use (device code, browser or broker). Pick **Helper script** if you use a credential helper, an executable that prints the credential to stdout at runtime, which fits organizations that already have tooling to obtain a Microsoft Foundry credential.